**I turned on caching for my little test thread with the Claude API, two short messages so far, and nothing seems to get cached. Did I set it up wrong?**

Probably not. On a message thread (the beta feature that holds your conversation server-side between turns), passing a top-level `cache_control={"type": "ephemeral"}` in each Python SDK request asks for prompt caching on each turn. Asking is only part of it, though: nothing is cached until the full conversation, counted together with `system` and `tools`, reaches the minimum cacheable length. A short test exchange can easily fall below that.

The length that matters is the whole conversation, not just the new messages in a continue request. Keep sending the same top-level `cache_control` value on every request, since it is one of the thread's fixed fields.